**A Tour of Claude Code 2.1.286 by Surface**

The changelog for Claude Code, Anthropic's agentic coding tool, marks some entries with the surface they apply to. This tour groups selected changes in version 2.1.286 by where a person meets them.

**In VS Code**

- A Bookmarks side panel keeps saved responses from Claude in view.
- Questions that Claude asks become part of the conversation: once a question card is answered, a Questions row lists each question with the user's picks.
- Question cards preview the highlighted choice by showing its mockup or snippet.
- Pressing Stop or Escape ends the current turn and nothing more. Background agents continue, and each can be stopped individually from the agent map.
- The "✻ Claude Code" item appears in the status bar of every window, which makes it possible to open Claude with no file open.

**In Claude Tag's admin settings**

The spend limits page has a new Add channel button. It takes a channel ID or a Slack link, and a limit can be set on any channel this way, private channels included.

**In commands and skills**

The output of `/ultrareview` lost its browser link, and so did the output of `claude ultrareview`. In the `claude-api` skill, the Managed Agents examples now create environments with limited networking.